An organization teaching Claude a workflow sometimes needs more than written guidance. A complex operation may call for executable code in Python, JavaScript or another language. A deliverable may start from a pre-built Excel or document file that gets customized, and a task may depend on data files, configuration or assets. A custom skill can carry all of this alongside its markdown, in the three bundled file types known as scripts, templates and resources.